A freelance photographer mentions, without much heat, that drag-and-drop uploads fail in her gallery app, although the upload button still does the job. The agent reading her note wonders whether it needs attention this afternoon or can wait its turn.

Under the priority framework in the ticket-triage skill of Anthropic's customer-support plugin, the ticket fits P3 (Medium). That level describes a partially broken feature with a workaround available, affecting a single user or small team. The issue is inconvenient but does not block critical work, and the customer is not escalating urgently. The photographer's case meets each point, with the upload button serving as the workaround.

The skill's SLA expectation, its timing commitment for the level, is a response within 1 business day and a resolution or update within 3 business days.